After an overnight crash, a vineyard's attachment-only scanner came back healthy, but hours later no uploads to Claude were reaching it. Its log showed incoming prompt messages, which the code dropped without replying.

Those were recovery checks. Inference hooks in Claude Enterprise has a circuit breaker that trips on failures from the organization's AI security server, and after a trip the recovery checks send only a prompt. **Test connection** likewise sends only a test prompt. A server that serves file checks (beta) alone must therefore still return an allow or deny verdict for prompts. When it doesn't answer, the breaker stays tripped until someone turns **Enforce verdicts** back on. The developer adds a prompt handler that returns a valid verdict, confirms it with **Test connection**, and turns **Enforce verdicts** back on.